# `lesson.json`: one baseline for every lesson package

The `k12-lesson-plan-creation` skill, in Anthropic's GitHub repository anthropics/k12-teacher-skills, builds classroom-ready, standards-aligned lesson plans. Its output is a package of several documents, and at Step 5a, before any of them exists, Claude writes a file called `lesson.json`. This happens on every output path.

The file settles what the package contains: the set of documents, every task, support, answer space, vocabulary item, look-for and teacher note, and the exact wording of anything printed in more than one document. Because all pages come from it, the lesson plan, student materials and observation template cannot disagree, whichever way they are made.

Structurally it is a single file with two top-level keys. The first, `shared`, is a registry where content is entered once. The second, `documents`, is an array in which each document is authored as free-form `sections` made of `blocks`. Claude writes the file in the working folder, and on the Word path the render command copies it beside the documents. A filled-in worked example lives at `references/example_lesson.json`.

The paths use the file differently. The Word path renders it block by block. Otherwise, Claude Docs and Design pages are made from it, and on that canvas the skill tells Claude to render each block however serves the page and to do itself what the Word renderer does automatically, such as sizing answer boxes and drawing ruled lines. This works because block types are a content inventory, not a layout: an `answer_box` says only that there is room to write here.

One rule keeps the baseline authoritative. Claude never re-types lesson content into a document from memory, and any later content change goes into `lesson.json` first.